**Briefing: What skill-creator Provides and What It Leaves to the Author**

The skill-creator skill helps users build skills for Claude and iterate on them. Claude.ai users find it in the plugin directory, and Claude Code users download it. Anthropic's skills guide gives this prompt for starting it:

```
Use the skill-creator skill to help me build a skill for [your use case]
```

**What it produces.** From a description written in natural language, skill-creator generates a skill. Its output includes a SKILL.md file in the proper format with frontmatter, along with suggested trigger phrases and a suggested structure.

**What it does not produce.** The guide is explicit about a limit. Although skill-creator assists with designing and refining a skill, it neither executes automated test suites nor delivers quantitative evaluation results.

**Why the limit matters.** One of the testing areas in the guide, performance comparison, rests on measurement. Its goal is to prove that the skill improves results over a baseline where no skill is used, relying on the metrics from the guide's Define Success Criteria step. The guide shows what such a comparison might look like:

| Measure | Without skill | With skill |
|---|---|---|
| Instructions | User provides them each time | Automatic workflow execution |
| Exchanges | 15 back-and-forth messages | 2 clarifying questions only |
| Failed API calls | 3, requiring retry | 0 |
| Tokens consumed | 12,000 | 6,000 |

These figures are an illustration rather than a reported result. An author who wants numbers of this kind for a real skill has to gather them by some means other than skill-creator.